**QuickBooks, Xero and Zoho Books compared: CSV exports for the tax-season-organizer skill**

Anthropic's small-business plugin includes the tax-season-organizer skill, which has a quarterly mode built on a profit and loss report (P&L) and a year-end mode that covers contractor payments for 1099 preparation. When a connector is unavailable, the skill's CSV fallback has Claude request exported files, and the request differs by ledger.

**QuickBooks.** The P&L comes from Reports → Profit & Loss → Export, with an ampersand in the report name.

**Xero.** The P&L comes from Reports → Profit and Loss → Export. For the year-end path, Claude can ask for either Xero's 1099 report or a Payable Invoice Summary by contact.

**Zoho Books.** Its P&L path matches Xero's: Reports → Profit and Loss → Export. The year-end export is the Payments Made report by vendor.

Whichever ledger produced it, an uploaded P&L is read the same way. Claude looks for `Description`, `Amount` and `Type`, where `Type` distinguishes Income from Expense. The payment-processor files have their own expected columns. A PayPal export should show `Name`, `Type`, `Amount`, `Date` and `Transaction ID`, while a Stripe export should show `Description`, `Amount`, `Created date` and `Status`. `Amount` is the one column name that appears in all three lists. The skill warns that column names vary by export, so a given file may label these fields differently from the names listed here.